**So after February 16, 2027, Auto mode in Claude Desktop on 3P will run everything unchecked, right?**

No. What ends on February 16, 2027 is Claude Code's built-in safety check, which reviews Auto mode actions when the model provider doesn't. Sessions that get the provider's review work as before. An action that needs a review and doesn't get one either waits for a user's approval or doesn't run.

If you use Microsoft Foundry, confirm before that date that the provider reviews actions for each model your users can select, and update Claude Desktop to 19.9903.1 or later on every device.